The independence instruction for parallel tool use on the Claude API is a single sentence added to the system prompt:

```text
Only batch tool calls that are independent of each other.
```

A batch here is the set of tool calls that Claude returns in one response. The line reduces how often calls that depend on each other appear in the same batch. It lowers the frequency only, so any call that fails or is skipped because of ordering still needs a `tool_result` with `is_error: true`.